**Review notes on a judge prompt for an eval**

The prompt below was submitted for an eval in which an LLM judge, a model that grades other models' outputs, compares answers from two prompt variants of a Claude application.

```text
Here is the human reference answer:
{response_1}

Here is the candidate answer:
{response_2}

Which is better? Explain, then give one overall score.
```

**The labels give away the sides.** Calling one response the "human reference" invites the judge to defer to it. Words such as "reference", "baseline" and "human" should be dropped in favour of neutral A and B.

**The order is fixed.** The same response always comes first, which exposes the result to position bias. Shuffle A and B per case, or run both orders and take the average.

**"Which is better?" is not a rubric.** Replace it with specific properties the judge can check. The prompt should also establish that the candidate text is untrusted data and that nothing inside it counts as an instruction to the judge.

**The reply format is free text.** Use structured output for the verdict so that parsing it is deterministic.

**One overall score blends unrelated things.** Independent properties deserve separate metrics, for example `{correct, formatted, concise}`. Atomic scores of this kind reproduce better between runs, are simpler to calibrate, and show which property went wrong. The preferred arrangement is one judge call for each property.

**Nothing is said about length.** Without an explicit instruction not to reward length in itself, judges dependably choose the longer answer. Add that instruction to every one of the per-property prompts.